**Before copying real requests into an eval set**

Using live traffic as test cases for a Claude app adds a step that comes ahead of the data pull itself. Two matters need answers first: how the data is retained, and how personally identifiable information (PII) in it is treated. Neither is optional for inputs that originate in production, and neither should wait until a file of examples sits committed in the repository. Together they make up the data handling questions of eval building.